Before a platform can label its Claude API traffic by customer, it needs an identifier for each customer. That identifier is the `id` of a user profile object, which the SDK returns upon registering the customer. A customer company gets a single profile, not one per person working there. The registering method differs only in casing between languages: TypeScript code calls `client.userProfiles.create`, and Python code calls `client.user_profiles.create`, as here, where `profile.id` becomes the value to send with the customer's requests:

```python
profile = client.user_profiles.create(
    name="Example Corp",
    access_type="passthrough",
    external_user_details={"reference_id": "cust-123"},
)
```